Should a long report be cut into portions of equal size, or divided along its headers and sections? Both are possible, they are only two of many methods, and each carries trade-offs that a developer has to weigh against the use case at hand. This choice of how to chunk text is one of the challenges of Retrieval Augmented Generation (RAG), the technique that supplies Claude API prompts with only the relevant pieces of a document.